On Claude Fable 5.1, a strict anti-Markdown prompt should be removed or swapped for a shorter formatting rule. Such a prompt, for example an `<avoid_excessive_markdown_and_bullet_points>` block that restricts lists, bold and italics in favor of prose paragraphs, gives more control over Markdown. Claude Fable 5.1 already formats sparingly, though, and a prompt that strict can suppress structure that the content needs.